**Does allowing a plugin exempt it from future scans?**

*I allowed a blocked plugin in our Claude Enterprise organization last week, and the author is about to ship changes. I'm assuming it's on some kind of trusted list now and the new release goes straight through?*

It doesn't go straight through. An allow applies to one specific version of a skill or plugin. For that version, members who have access can use it and the banner from Claude's security scan disappears. The next version is scanned again, so your author's release gets its own result. Like any update, it can't be used until its scan passes or ends in a warning, and if it's blocked, it needs a fix or a separate allow.